**When claude.ai usage limits stop applying to Claude Code requests**

A developer with a claude.ai subscription can send Claude Code requests that the subscription's usage limits don't cover. This happens when the requests authenticate with something other than the subscription login. The condition is that a gateway credential variable, which holds the credential issued for an organization's LLM gateway, or `apiKeyHelper` is active. In that state, Claude Code puts that credential on its requests in place of the claude.ai login.